`events.list()` returns the event history of a Claude Managed Agents session, and that history includes prompts and messages. In the TypeScript SDK the call looks like this:

```ts
for await (const event of client.beta.sessions.events.list(session.id)) {
  handle(event)
}
```

An API key placed in the system prompt or in a user message would come back through this call. The same text is also included in the session's compaction summaries. Prompts and messages must therefore never carry API keys.